**Three user types in litigation-legal setup**

A founder, contracts manager, business lead, or HR or procurement person who has an in-house or outside attorney to consult falls under "Non-lawyer with attorney access." Someone handling matters alone picks "Non-lawyer without regular attorney access." Attorneys, paralegals and legal ops staff under attorney oversight choose "Lawyer or legal professional." These are the three answers to the question of who will be using the plugin day to day, which is asked in Part 0 of the cold-start interview for the litigation-legal plugin in anthropics/claude-for-legal.